**Q: We use Claude Tag in Slack. How can people tell who halted a reply, and why does asking for routines in a thread return a shorter list than before?**

Both behaviors are listed in the Claude Code 2.1.281 changelog. After someone presses Stop, Claude Tag posts a short line in the Slack thread. The line names the person who stopped Claude's response and says to mention @Claude to continue. The shorter list comes from a separate change: when asked for routines inside a Slack thread, Claude Tag shows that thread's own scheduled tasks by default instead of every routine in the channel.